**Q: Does Anthropic count crashes in the Claude Office add-in? Tied to users?**

Yes to the count, no to the identifiers. Claude for M365 sends Anthropic a crash metric that counts errors the add-in did not catch. The metric is labeled with the Office app and its platform, and it carries no identifiers.

Don't confuse this metric with crash log records, which are a separate item. Those travel with the add-in's other logs, to Anthropic or to your custom collector (an OpenTelemetry collector your organization configures), and they include a session ID among their fields. The uncaught-error metric has no such ID.